**Our deployment runbook is about 30 lines long and currently sits in CLAUDE.md. Is that the right home for it in Claude Code?**

It should move to a skill. Anthropic's June 18, 2026 article "Steering Claude Code: when to use CLAUDE.md, skills, hooks, and subagents" lists a 30-line procedure in CLAUDE.md as something to relocate, and says procedures belong in skills. A deployment runbook or a security review checklist should live in `.claude/skills/`, where the body loads only when the skill is invoked. At session start, only a skill's name and description load. The root CLAUDE.md file, by comparison, loads at session start and stays in context for the whole session, so each line of your runbook costs tokens even when nobody is deploying.